Usage limits come first and credits come second when a widget on a phone's Home Screen asks Claude something. Each time the widget asks Claude, it counts toward the user's usage limits, and after that it draws on credits if the user has them on. This order applies to the personal Home Screen widgets that Claude makes in the Claude app for iPhone, iPad, and Android, a beta announced on December 14, 2026.